When a customer's budget is unknown, a choice of two or three price tiers helps, but going past three paralyzes the decision. An unlabeled menu makes the customer do the owner's job, so one tier should be marked as recommended with a one-line reason. Every tier must be work the owner is willing to deliver, since a low-priced option that turns out badly harms the owner once chosen. These rules belong to the pricing method of the proposal-builder skill in Anthropic's small-business plugin.